**The API cut my long request off on its own clock. Could the last content block be half-written, and is the work gone?**

A Claude Messages API response with `stop_reason: "server_timeout"` contains only complete blocks in `content`, so no block is half-written. The response as a whole is still unfinished: the API ended the request at or before its server timeout, and you should handle the result as truncated.

The work isn't necessarily lost. This stop reason occurs only on requests that enable Resumable Messages, a beta feature that lets one turn span several requests. Inspect `stop_details.resumption`. A `type` of `available` means the object carries a token, and you resume the turn with it. Any other `type` is the no-token case in Resumable Messages troubleshooting.